**Does Enterpret pull from Gong and Zendesk? I heard it handles something like fifty tools.**

Yes on both counts, according to Enterpret's listing in the Claude marketplace. The listing says Enterpret brings together feedback from 50+ sources, and it names Gong and Zendesk among them. The other sources it names are Intercom, Salesforce, the App Store, Google Play, G2 and Qualtrics, followed by "and more," so those eight are examples and not the complete set. Enterpret is the customer feedback product that you connect to Claude in order to analyze what customers are saying, and the 50+ figure is the listing's own claim about how many places that feedback can come from.